One planning model in a market-research agent hands dozens of small jobs to helper models: pull the price off this product page, label that review as positive or negative, decide which analyst gets a finding. With a large model doing each small job, users wait a long time for reports.

Claude Haiku 5.5 suits those helpers. It is built for work that arrives in high volume and has to finish quickly, namely classification, routing, extraction, and subagent tasks, where a subagent is a helper model handling a delegated piece of work. Its comparative latency rating is Fastest in the current lineup.

To use it, the developer sets the helpers' model to `claude-haiku-5-5` on the Claude API. The rating is relative and promises no fixed response time: actual latency depends on prompt length, output length, and thinking effort.